**How many plugins fit in one marketplace?**

*We're planning to publish a large number of internal plugins from our pipeline. Is there a ceiling per marketplace, and can I track it by counting what the API lists?*

One plugin marketplace in a Claude Enterprise organization holds up to 1,000 plugins. Anthropic can raise that limit.

Counting list results may leave you short. The limit includes plugins that the Plugins API does not list, so the number you get from `GET /v1/organizations/plugins` filtered by marketplace can be lower than the number counted against the cap. Leave some headroom in your pipeline's own check. The cap is one of the upload requirements, so an upload that is refused for exceeding it returns `400` and stores nothing.